**`claude purge [path]`**

`claude purge [path]` deletes a project's local Claude Code state. That covers items such as transcripts, task lists, debug logs, file-edit history, prompt history lines, and the project's entry in `~/.claude.json`. Run without `[path]`, it offers an interactive list to pick from. The flags are:

- `--dry-run` previews the deletion.
- `-y`/`--yes` skips confirmation.
- `-i`/`--interactive` confirms each item.
- `--all` covers every project.

```
claude purge ~/work/repo --dry-run
```